**I'm debugging and want the exact JSON that Claude Code sends to and gets back from the API. Can telemetry capture it without cutting it off?**

Use `OTEL_LOG_RAW_API_BODIES`. It makes Claude Code emit Anthropic Messages API request and response JSON as `api_request_body` and `api_response_body` OpenTelemetry log events. A value of `1` puts the bodies inline, truncated at the content limit. For complete bodies, use `file:<dir>`, which writes them untruncated to disk and emits a `body_ref` path in place of the inline text.

This is off by default, and the bodies can contain the entire conversation history. Set it in your shell, user settings, or managed settings; project and local settings are ignored for this variable.

```bash
export OTEL_LOG_RAW_API_BODIES="file:/home/you/claude-api-bodies"
claude
```